**Q: I'm looking for `X-Webhook-Signature` on incoming Managed Agents webhook requests and it isn't there. Are these deliveries unsigned?**

They are signed, but you are looking for the wrong header. Every Managed Agents webhook delivery from Anthropic is HMAC-signed and carries three headers:

- `webhook-id`, the event's ID, the same value as the payload's top-level `id`;
- `webhook-timestamp`, the time of the delivery attempt;
- `webhook-signature`, the signature.

A single `X-Webhook-Signature` header is not the wire format, so code that checks against it won't verify anything. Drop the custom check and hand the raw body and the untouched headers to the SDK's `client.beta.webhooks.unwrap()`, which verifies the signature and returns the parsed event.